An engineer on a library-cataloging assistant has set aside a handler and a shared inbox to catch the moment when a library disconnects its billing. Weeks pass, one library leaves, and both stay silent.

Nothing was misconfigured. The assistant uses Linked billing, the beta Claude Platform feature that lets a customer's Claude organization pay for an app's usage. Customers unlink an app on Anthropic's Linked platforms page, outside the developer's product, and Anthropic doesn't report it to the developer: there is no webhook event and no email. The unlinking email goes to the customer's own Admin and Billing members.

The handler and inbox should give way to a check that the app runs itself. The developer has to decide how often to check whether each library is still linked, and then build that schedule into the back end.